The Kiteworks MCP Server offers Search as one of its key features. This Claude marketplace plugin, which connects AI assistants to a Kiteworks instance through the Model Context Protocol (MCP), can find both files and folders. Its listing names four things that a search can be based on: name, path, content, and date range.